A line such as "HubSpot — One place for every lead, customer, deal, and conversation…" sounds like marketing to a business owner, who stops listening. Owners need no introduction to HubSpot, QuickBooks, Gmail or Calendar, according to the guidance that cites this line as a bad example. Claude is instead told to talk about the capability a connection provides. The guidance is one of the gotchas in smb-onboard, the onboarding skill in Anthropic's Small Business plugin.